**Claude Code v2.1.207 and `${user_config.KEY}` substitution**

Version 2.1.207 marks a change in how Claude Code handles `${user_config.KEY}`, a reference to a plugin option. In earlier versions, when a plugin hook, monitor, or MCP `headersHelper` shell command contained such a reference, Claude Code substituted the value into the shell command. From v2.1.207 on, it refuses to start the component when the substituted string would be passed to a shell, because a value with `$(...)`, backticks, or `;` would run as code.